One boolean is enough to keep a new vaulted secret out of request bodies in Claude Managed Agents. When an API request creates an `environment_variable` credential and includes the location object, any field it doesn't mention is set to `false`:

```json
"injection_location": { "header": true }
```

That line produces a header-only credential. The opposite happens if the create request carries no such object at all, because header and body substitution are then both enabled. The field with these two create-time defaults is `injection_location`.